Everything worked until a developer at a pet-grooming marketplace narrowed her query. She uses Claude Platform on AWS and wanted only the entries about Anthropic staff viewing data, so she appended a filter with literal square brackets to the URL. Now the signature doesn't match.

The Compliance API Activity Feed accepts an optional filter that returns only Access Transparency events, whose type is `anthropic_access`. It belongs in the query string with the brackets URL-encoded as `%5B%5D`:

```http
GET /v1/compliance/activities?activity_types%5B%5D=anthropic_access
Host: aws-external-anthropic.{region}.api.aws
anthropic-version: 2023-06-01
```

Requests on Claude Platform on AWS are signed with AWS credentials, and the signature won't match if the brackets are left unencoded. She should write `activity_types%5B%5D` and make sure that it stays encoded in the request she sends. `{region}` is the region of one of her workspaces.